**Q: Why does the Add key dialog show me an "Organization ID for the key policy"? I just want to paste my ARN.**

It's there so you can compare it with your AWS KMS key policy first. When you add a customer-managed encryption key (CMEK), on Claude Platform or on Claude Enterprise, confirm the policy contains that ID before pasting into **KMS key ARN**. The ID belongs in the condition on the statement that grants Anthropic's role `kms:Encrypt` and `kms:Decrypt`:

```json
"Condition": {
  "StringEquals": {
    "kms:EncryptionContext:anthropic:org_uuid": ["<ORGANIZATION_UUID>"]
  }
}
```

The value is your Anthropic organization's UUID without the `org_` prefix. Leave the condition in place, because verification fails without it. On Claude Enterprise, adding the key can't be undone.